**Reaching a private MCP server from a request or from an agent**

Some applications on the Claude API send individual requests, while others run agent sessions. Either kind can reach a Model Context Protocol (MCP) server hosted in a private network. Direct requests go through the Messages API, and agent sessions go through Claude Managed Agents. These are the two APIs that support MCP tunnels on Claude Platform. Support in each is at research preview status and covers all models, so the choice between them does not depend on tunnel status or model coverage.